Tagging claude.ai projects through the API is a beta capability. A developer who works with the project tag endpoints, whether for classic projects or for projects in the new projects experience, is therefore using a feature that has its own beta header. The value of that header is `ce-project-tags-2026-10-09`.